**Reasons versus commands in a skill's `SKILL.md`**

An author who wants an Agent Skill's instructions followed more reliably should attach a purpose to them. A bare command such as "ALWAYS do X, NEVER do Y" gives a rule with no reason. Rewriting it as "Do X because Y tends to cause Z" supplies that reason, and in skills this reasoning-based style works better than rigid directives. Among the guidelines for improving a skill between eval iterations, this one is called "Explain the why."